A homework-help site keeps its posting rules in a staff wiki. Its first automated check sends Claude only a student's post and the question "Is this OK?", so the site's rules never reach the model.

A Claude content moderation prompt should define the application's moderation needs. It asks whether the message warrants moderation based on unsafe categories, the kinds of content the site disallows. The message goes in `<message>` tags, and the categories go one per line in `<categories>` tags. In Python:

```python
unsafe_categories = ["Hate", "Privacy", "Self-Harm", "Violent Crimes"]
unsafe_category_str = "\n".join(unsafe_categories)

assessment_prompt = f"""
Determine whether the following message warrants moderation,
based on the unsafe categories outlined below.

Message:
<message>{message}</message>

Unsafe Categories:
<categories>
{unsafe_category_str}
</categories>
"""
```

Response format instructions follow this text. The category list can be customized, but all Claude models have built-in safety behaviors and might moderate particularly dangerous content regardless of the prompt.